Whether a desktop control request on the Claude API needs a beta depends on which tool it declares. Sending the beta `computer-use-2025-11-24` is part of using the earlier computer use tool, `computer_20251124`. No beta header at all is required by the current form. Listing both tools as a fallback isn't possible, since they can't share a request. The current form is the computer toolset:

```json
{"type": "computer_toolset_20260801"}
```